**A colleague insists Claude Mythos 5.1 is already on its way out because a newer Mythos model exists. Is it deprecated?**

Its lifecycle status says otherwise: Claude Mythos 5.1 is listed as Active (verification required). The parenthetical means that only organizations verified through Anthropic's verification programs can use it. The model was released on September 1, 2026, and its retirement will come no sooner than September 1, 2027, one year after release. Read that second date as the earliest possible retirement, not as a scheduled shutdown day. Your colleague is right about one thing: Claude Mythos 5.2 is now the current Mythos model, though 5.1 remains active.